**Q: Zoom Video SDK, Flutter. Which events first?**

The partner-built Zoom plugin in Anthropic's knowledge-work-plugins repository names five groups of typical events to prioritize in its Flutter "Event Handling Pattern" example. Session join and leave events head the list. User events follow, covering a user's join, leave, video status and audio status. Share status is the third group. The fourth is error events together with subscribe-fail events, so failures are among the priorities alongside the normal flow of a call. The last group is chat and command channel events.

Under the same example's pattern, you map the `EventType` values to handlers and route the events through one reducer or state manager.